**`build` and blocking I/O in the Anthropic Rust SDK**

The builder's `build` method in the Anthropic Rust SDK reads credential profiles with blocking I/O, which means the call waits for each read to finish before it continues. Profiles appear at two steps of the credential search that `build` runs when neither `ANTHROPIC_API_KEY` nor `ANTHROPIC_AUTH_TOKEN` is set: the profile named by `ANTHROPIC_PROFILE` at step one, and the active profile at step three.